**What the auto mode classifier trusts by default**

The classifier in Claude Code auto mode, the model that reviews actions instead of you, trusts your working directory and the git remotes that were configured for it when the session started. A remote added with `git remote add` or repointed with `git remote set-url` during the session isn't trusted. Everything else is treated as external until you configure trusted infrastructure.